**Q: When does `/new-sdk-app` count as done? As soon as the files are written, right?**

No. The `/new-sdk-app` command of the Agent SDK Development Plugin (`agent-sdk-dev`, in the `anthropics/claude-plugins-official` repository) sets up a new Claude Agent SDK application, and it tells Claude: "Do NOT consider the task complete until the code passes verification". What passing means depends on the language.

For TypeScript, Claude runs the type check below and must fix all type errors before finishing:

```bash
npx tsc --noEmit
```

For Python, Claude verifies that the syntax and imports are correct. A project whose files exist but whose code still fails these checks is unfinished under the command's rules.